**`apiKeyHelper` key refresh in Claude Code 0.2.74**

`apiKeyHelper` supplies Claude Code with dynamically generated API keys, and version 0.2.74 (April 18, 2025) added support for refreshing those keys with a 5 minute TTL (time to live). The same release expanded the Task tool, which from then on could perform writes and run bash commands.